**Claude Haiku 5.5: release profile**

Claude Haiku 5.5 joined the Claude Platform lineup on October 7, 2026, under the model ID `claude-haiku-5-5`. Anthropic introduced it as its most capable model tuned for high-volume and latency-sensitive work. At launch the model had these specifications:

- Context window: 1M tokens
- Maximum output: 128k tokens
- Reasoning: adaptive thinking, together with the effort parameter

Developers coming from Claude Haiku 4.5 should review their requests before switching, because code written for that older model can break on Claude Haiku 5.5.